**Per-user cost export lost its email column**

Our finance export pulls per-user usage and cost reports from the Claude Enterprise Analytics API. Since switching to API version `2026-10-21` the email column is blank, and the activity summary job finds nothing either. Did our permissions change?

**Answer:** Check your field names first, because two were renamed in `2026-10-21` and the old ones are no longer returned. In per-user usage reports and per-user cost reports, the email moved from `actor.email` to `actor.email_address`. In activity summaries, the field formerly called `summaries` is now `data`. Code that still looks up `actor.email` or `summaries` finds nothing in a `2026-10-21` response. Point the export at `actor.email_address` and the summary job at `data`.